A price recommendation that rests on 4% of revenue but reads as if it covered the entire company misrepresents the business. So does a margin analysis or a "top products" section for a board built the same way. Anthropic's Small Business plugin treats such output as the same error as publishing a gross margin of 100%, reached by another route. The comparison appears under Trap 5, on partial product detail, in the plugin's QuickBooks report traps file.